# When the Default Edit Has an Alternative in `anthropic` Python SDK 1.x

Nearly every edit in a 0.x to 1.x upgrade of the `anthropic` Python SDK has one right answer. Two have a default and a second route, and the project owner picks the route.

## Sampling parameters

The default is to delete `temperature`, `top_p` and `top_k` from SDK calls. Moving one into `extra_body` requires a yes to every question:

- Does the code still send API version `2023-06-01` once upgraded?
- Does this particular call pin an older model?
- Does the call visibly depend on the setting?

A single no means removal. A call that pins an older model but shows no dependence on `top_p`, for example, loses the parameter.

## HTTP imports

The SDK's HTTP layer is now `httpx2`, the maintained fork of `httpx`. One route edits the imports so that objects exchanged with the SDK come from `httpx2`. The other calls the alias at the top of an application entry point:

```python
import httpx2
httpx2.alias_httpx()
```

The alias carries extra weight in projects whose mocking or instrumentation patches `httpx`, because it is what covers `respx`, `pytest-httpx`, `vcrpy`, OpenTelemetry and Sentry. Either route imports `httpx2`, and a project that imports it declares `httpx2>=2.0`.

## Other owner decisions

Four more items need the owner's judgment: the Python 3.10 floor with its CI matrix, the model for calls ported from `completions.create` to the Messages API, headers duplicated under two casings, and Bedrock regions together with any code that consumed invocation metrics.